**I registered a `session.status_idled` webhook to answer approvals for my scheduled Claude Managed Agents runs. That covers everything, surely?**

Not with async tools enabled, because that webhook might not arrive. Add a timer that lists the events of `running` sessions too, and answer each paused call only once.

The webhook is still needed. A tool call with `evaluated_permission: ask` waits indefinitely in a scheduled session, since no client is streaming it. The handler, whose URL you register in Console, lists the session's events and replies to each paused call with `user.tool_confirmation`. Its default answer should be to deny, unless the user has supplied a rule for which calls to allow.